# Product switches on the Claude for Government Config page

Claude for Government gives tenant administrators and organization owners one place to set product behavior for the people they manage: the **Config** page in the admin portal. Its sidebar lists categories, and every setting sits under one of them. A setting can be given a value at the tenant level and at the organization level, except where it is noted otherwise. Some settings name a minimum product version, and versions older than that minimum ignore the setting.

Three settings in the **Product availability** category decide whether a whole application is available:

| Setting | What it makes available | Default |
| - | - | - |
| **Claude Desktop** | The Claude Desktop app | On |
| **Claude Code** | The Claude Code command-line tool | Off |
| **Claude for Microsoft 365** | The add-in for Excel, Word, and PowerPoint | Off |

When one of these is turned off, the members covered by the setting can no longer use that application. The tenant's decision limits the levels below it: if the tenant has turned a product off, an organization cannot turn it on.

The three switches act on applications. They leave accounts untouched, and they are not a security boundary. An administrator who turns off **Claude Desktop** has removed one application from the affected members and has not deactivated anyone. When the aim is to cut a single member off from everything at once, the right action is to deactivate that member's account.